**Looking for Slack-related Claude Tag controls in the Claude Console**

Someone who searches the Claude Console, or a Claude Platform organization or workspace, for a way to manage Claude Tag in Slack is looking in the wrong product. Those resources and API usage are unrelated to Claude Tag, which is part of claude.ai. To manage it in Slack through code, the interface to use is the Claude Tag API, a beta that is limited to organizations on Claude Enterprise.